The tool names `search_apis`, `load_execution_info`, and `execute` all belong to one entry in the Claude marketplace. Together they make up the three tools that entry lists for use in Claude. The entry is Jentic, which lets a user describe a project in plain language and find fitting APIs among more than 10,000.